**Dashboard says Healthy but sessions sit in the queue**

*This one's confusing me. The Cloud environments page shows our Claude Code self-hosted environment as Healthy, so the runner must be fine, right? Yet nothing gets picked up.*

Healthy doesn't prove that a runner is working. Some startup steps run after the runner registers with your environment, such as `--configure-git` and the Anthropic git proxy's credential setup. If one of those steps fails, the process exits, but the environment can go on listing that runner for a few minutes. During that time the **Cloud environments** page can read **Healthy** while no runner picks up work.

When sessions stay queued in an environment that looks healthy, check whether your supervisor is restarting the runner. Self-hosted environments are in public beta on Team and Enterprise plans.